**Reviewing a pull request that "enables" dynamic filtering**

*A colleague's PR moves us to `web_search_20260318` on a Claude 4.6 model. Its checklist also says to add a `code_execution` tool and find the beta header, so Claude can filter results. We run no other code. Approve?*

Drop both checklist items. Dynamic filtering, where Claude writes and runs code to filter search results before they reach its context window, is built into Claude API web search and web fetch versions dated `_20260209` or later. On Claude 4.6 and later models it activates automatically, with no beta header and no separate `code_execution` declaration.

```json
{ "tools": [{ "type": "web_search_20260318", "name": "web_search" }] }
```

Declare code execution only if the app needs it for its own analysis, file processing or visualization, and then use `code_execution_20260120` or later.